**Q: Our process is built from steps that are each public, but nobody else has put them together the way we have. A former engineer left with notes on it. How would the claude-for-legal triage skill look at whether it's even a secret?**

The `infringement-triage` skill in Anthropic's ip-legal plugin flags three points. One is whether the information is not generally known, either to the public or to others in the industry who can obtain economic value from disclosure. Another is whether it has independent economic value, actual or potential, derived from not being generally known. The third fits your facts: the skill notes that a combination of public elements can be a trade secret, citing *Altavion v. Konica Minolta* and the Restatement view. These are flags for an attorney, and the skill does not conclude.